A backend developer already has a project called "Billing" in Claude Desktop on third-party (3P), the setup that uses his organization's own inference provider. His claude.ai account has a "Billing" project too, and he is thinking of renaming one of them before bringing his history over, just to avoid a clash.

The import wizard handles the name match for him. When an imported project has the same name as a project already in Claude Desktop, the wizard's **Duplicates** step lists it. That step comes after the import finishes, so he runs the import first and decides afterward. Each duplicate gets two choices: **Merge into existing**, which moves the imported chats and sessions into his current project, or **Keep separate**, which leaves both projects in place.